`<technique>-aggregate-document` is the key under which an Allotrope Simple Model (ASM) file, a JSON representation of laboratory instrument data, stores its data. It contains a `device-system-document` and an array named `<technique>-document`. Every entry in that array has a `measurement-aggregate-document`, which in turn holds a `measurement-document` array. The schema overview of the instrument-data-to-allotrope skill in Anthropic's bio-research plugin shows the nesting this way:

```json
"<technique>-aggregate-document": {
  "device-system-document": { ... },
  "<technique>-document": [
    {
      "measurement-aggregate-document": {
        "measurement-document": [ ... ]
      }
    }
  ]
}
```